A ferry company's ticket kiosk backend is written in Java, and a developer has its `pom.xml` open, ready to add Claude for answering timetable questions through the company's Azure account.

Claude in Microsoft Foundry takes two Maven dependencies from Anthropic's Java SDK. Both use groupId `com.anthropic`: the main library `anthropic-java` and the Foundry library `anthropic-java-foundry`, here at version 3.27.0.

```xml
<dependency>
    <groupId>com.anthropic</groupId>
    <artifactId>anthropic-java</artifactId>
    <version>3.27.0</version>
</dependency>
<dependency>
    <groupId>com.anthropic</groupId>
    <artifactId>anthropic-java-foundry</artifactId>
    <version>3.27.0</version>
</dependency>
```

A third dependency applies only if the backend authenticates with Microsoft Entra ID. In that case the build also needs the Azure Identity library, `com.azure:azure-identity`. Its version number does not follow 3.27.0; she looks up the latest version on Maven Central and uses that.